**Exposed key, Secret, directory or token pair on an MCP tunnel**

Suppose the `mcp-tunnel` Secret or the `data/` directory of a tunnel install might have been seen by an outsider. Either one can hold the private key of the certificate authority (CA) or server certificate, so possible exposure counts the same as possible exposure of the key itself. Possible exposure of both token types, a setup token together with a connect token, is treated equally seriously. Each of these situations calls for Claude Enterprise's full MCP tunnel compromise response: shutting down the tunnel and replacing it.